Effort is the main setting in Claude Code that controls how long Claude thinks before it answers. You change it inside a running session with the `/effort` command followed by a level, as in:

```
/effort high
```

On most plans and providers, a new session runs the default Claude Opus model at `medium` effort. That level is plenty for everyday feature work where the scope is clear, so many tasks need no adjustment.